**Q: What's the "Network events" export in Claude Tag? Can I count on it listing every outbound call?**

Network events are the entries in the **Network events** export on the Claude Tag **Activity** page. They cover outbound requests that Claude makes through Agent Proxy or through a self-hosted Agent Proxy. Anthropic can keep them for Claude Tag sessions, which are Claude's units of work in Slack, and for the sessions and routines those sessions start.

Don't treat the export as guaranteed to be complete, because Anthropic keeps these events on a best-effort basis. Organizations with some compliance settings get no network events at all.